# Three things called "upgrade" in a GKE install of Claude Managed Agents

Operators of self-hosted Claude Managed Agents on Google Kubernetes Engine (GKE) use one word for three events, and each has its own hazard.

**The cluster upgrade.** Sandboxes depend on the Agent Sandbox add-on, enabled with `gcloud beta container clusters update <cluster> --enable-agent-sandbox`. Its minimum is GKE 1.35.2-gke.1269000. An install made before 1.36.3-gke.1767000 sits on the add-on's `v1alpha1` API, and an automatic GKE upgrade can break its sandboxes. For that reason, a new install of the latest release raises the cluster to 1.36.3-gke.1767000 or later first, where possible. A cluster whose add-on was already on needs a migration check even with zero sandboxes.

**The `helm upgrade` command.** On GKE 1.36.3-gke.1767000 or later, the sandbox chart can refuse this command under Helm 4.0.0 through 4.1.0, even though it installs with them. Use a Helm version outside that range.

**The move to a newer release.** Some earlier releases keep the volumes of deleted sessions. Leaving such a release deletes those volumes permanently, so copy out the files that you need beforehand.

Installs in the `closed` or `gateway` egress mode have one more task before upgrading. A sandbox won't start if it can reach an address that should be blocked, so probe each address and port that the mode's startup checks cover, from a running pod where no session has run a command:

```bash
kubectl -n cma exec <pod-name> -c worker -- nc -z -w 3 <address> <port> && echo reachable
```

Seeing `reachable` predicts a failed check. A bare exit code from `kubectl` indicates a blocked address, and a complaint about the pod or `nc` means that nothing was tested.